**How Claude Desktop decides where SSH worktrees go**

When an organization restricts the folders that sessions may use, Claude Desktop leaves SSH session worktrees inside the project. Otherwise, a **Worktree folder** configured on the SSH connection wins over the Claude Code setting. That setting, supported in Claude Desktop v1.44121.0 or later, is read from the remote machine's `~/.claude/settings.json`, accepts an absolute path or one beginning with `~/`, and is named `worktree.location`:

```json
{
  "worktree": {
    "location": "~/worktrees"
  }
}
```